**System-role content in the middle of a Managed Agents conversation**

System-role content can enter a Managed Agents session (beta, Claude API) after the conversation is under way, where it becomes a new turn with `role: "system"` appended to the session. Only text is carried: every item in the `content` array is a block made of `type: "text"` plus a `text` string, with no image or document blocks. Such turns are recorded as `system.message` events, which List Events returns on request:

```
GET /v1/sessions/{session_id}/events?types[]=system.message
```